A newsroom's archive tool server has a login page. Samir, the admin, plans to log in with his own account so Claude can use the archive, and he wonders whether a separate account would also need access to Claude.

Claude Tag's **Sign in** option for a custom MCP server fits a server like this. An admin signs in once, and Claude acts as that account. The sign-in should use an account made for Claude, such as a service account, and not Samir's own. That account needs access to the MCP server, not to Claude.

After choosing the server from the **Claude's connectors** tab, Samir opens the **Sign in** tab, clicks the sign-in button, and enters the service account's details. He has to finish the sign-in in the same browser where he started it.